**@-mentioning files in the Claude Code VS Code extension is slow in my huge repo. Any fix?**

Check that `rg` is on your `PATH` and that you are on a recent version. Claude Code 2.1.327, from November 17, 2026, made @-mention file search in the VS Code extension faster in large workspaces when `rg` is on the `PATH`. The change also affected the results: they rank much as they do in the terminal version of Claude Code, and the search has less tolerance for typos. If a file you expect doesn't show up, check the spelling of what you typed after the `@`.